Twenty minutes is the time that Anthropic's customer story gives for creating HTML dashboards in Claude. The figure comes from a Q&A about a health data pilot in Burkina Faso, where the dashboard was made in the Claude chat and Claude Code wasn't needed. Later edits to the base HTML file are quick and can be made in natural language, according to Kristy Crabtree of the International Rescue Committee, the organization that ran the pilot.